# Skills in Claude Cowork

A skill in Claude Cowork is a reusable playbook. It takes the form of a folder of files and resources, and its purpose is to teach Claude to carry out one specific kind of work the way you want it done. When you start a task that matches the skill, Claude loads that playbook and follows it.

## How a skill comes into play

Calling a skill by name is optional. Claude recognizes that the task in front of it matches a skill you have installed and loads it automatically, at the moment it is needed. You can still be explicit when you want to, with a request such as "use the board memo drafting skill."

## What the folder can hold

Four kinds of files can go into a skill, and each has its own job:

1. **Instructions** tell Claude what to do. They live in the SKILL.md file.
2. **Assets** supply the raw materials.
3. **References** show what good work looks like.
4. **Scripts** run the repeatable parts the same way every time.

The SKILL.md file is the brief. It covers three things: what the skill does, when to use it, and how to do it. Write it as you would write a runbook for a new colleague, with enough detail that the colleague could do the work.

## Skills and plugins

A skill packages a specific workflow so that anyone on a team can run it and get a result of the same quality. A plugin is the larger unit: it bundles several skills and connectors into one installable package built around a job.